`client.Messages.Create` is the Anthropic C# SDK method that sends a non-beta request to the Claude API. It takes a `MessageCreateParams` from `Anthropic.Models.Messages`, and in the minimal form that object sets `Model`, `MaxTokens` and `Messages`. The program below awaits the call and prints the returned message.

```csharp
using System;
using Anthropic;
using Anthropic.Models.Messages;

AnthropicClient client = new();

var message = await client.Messages.Create(new MessageCreateParams
{
    Model = "claude-opus-5-6",
    MaxTokens = 1024,
    Messages = [ new UserMessageParam { Content = "Hello, Claude" } ],
});

Console.WriteLine(message);
```